A software company sells two things built on Claude: a general research assistant and an automatic expense-receipt sorter. It wants to extend the same enterprise safeguards to the businesses that buy either one, and its lead developer has started one rollout checklist for both.

One checklist may not fit. When a company offers Enterprise Frontier Safeguards (EFS) to its own customers, called end customers, most requirements depend on whether each offering is classified as promptable or non-promptable. The developer should settle that classification for each offering first, because it sets two things. The first is which end customers can be served with EFS: a promptable offering is limited to eligible ones. The second is how many user profiles are needed: a promptable offering normally takes one for each end customer, while on Claude Platform one profile marked as non-promptable can cover most of a non-promptable offering's end customers.